# Worked example: upgrading a file-editing agent from Claude Haiku 3.5 to Claude Haiku 5.5

A team runs a small agent on the Claude API that edits files and runs code. It was built for Claude Haiku 3.5 through the Messages API. After completing the changes shared with Claude Haiku 4.5 migrations, the team works through what is specific to the older model.

The configuration names `claude-3-5-haiku-latest`, an alias of `claude-3-5-haiku-20241022`. It becomes `claude-haiku-5-5`. A second script still on `claude-3-haiku-20240307` gets the same replacement, as does a deployment on Claude Models on Google Cloud (Google managed) that used `claude-3-5-haiku@20241022`.

Next come the tools. The agent declared `code_execution_20250522`, which runs Python only. The versions that Claude Haiku 5.5 accepts begin at `code_execution_20250825`, so the team picks that one. For file edits, it adopts `text_editor_20250728` under the tool name `str_replace_based_edit_tool` and deletes its handler for `undo_edit`, a command that this version does not have.

The last issue is a string comparison in the agent's Python code, where `value` is a string parameter taken from a tool call:

```python
if value == "done":
    finish()
```

Claude 4.5 and later models, Claude Haiku 5.5 among them, preserve trailing newlines in tool call string parameters. If the parameter arrives as `"done\n"`, the exact match fails. The team allows for that:

```python
if value.rstrip("\n") == "done":
    finish()
```